Suppose a web design freelancer builds an agent that opens a client's staging site, runs shell commands and patches stylesheet files. He budgets only for the browsing part, assuming the other abilities are bundled in.

They are not bundled. On Claude Platform, tools used alongside browser use keep their own token costs, and that holds for the computer use tool, the bash tool, the text editor tool and any tools of your own. Likewise, bash and text editor tools add their costs when paired with computer use. On Claude 4.7 and later models, the bash definition adds 325 input tokens and `text_editor_20250728` adds 974. On Claude 4.6 and earlier models the figures are 244 and 745. The freelancer should add the values for his model to the overhead of `browser_toolset_20260801`.